Both switches are on, libraries install, and the hive-monitoring tool server responds. Why, then, can a beekeeping cooperative's agent not find a single article about mite treatment? Its Claude Managed Agents environment, the reusable template for the session's container, has this network policy:

```json
{
  "networking": {
    "type": "limited",
    "allow_package_managers": true,
    "allow_mcp_servers": true
  }
}
```

Under `limited` networking, `web_search` and `web_fetch` depend on `allowed_hosts`, and here it lists nothing. In that state no `web_fetch` call returns a page and no `web_search` call returns a result. `allow_package_managers` covers registries such as PyPI and npm, and `allow_mcp_servers` covers the agent's configured MCP endpoints, but neither adds hosts for the web tools.

The developer should add the research sites, for example `"allowed_hosts": ["bees.example.com"]`, and list them in each tool's `allowed_domains` too. Those hosts then become open to the sandbox as well.